The outbound document check in the Claude for Manufacturing plugin requires every document that leaves the plant to be emitted between explicit delimiters, with nothing internal placed inside them. A customer quote uses this form:

```
=== CUSTOMER QUOTE — SENDABLE ===
…
=== END ===
```

A supplier RFQ package uses this one:

```
=== SUPPLIER RFQ PACKAGE — SENDABLE ===
…
=== END ===
```